**Q: Honestly, I just want to find our priciest claude.ai projects and push the per-project numbers into our data warehouse. Is the project and tag reporting meant for that, or only for chargeback?**

Both of your goals are intended uses. In Claude Enterprise organizations, the Usage and Cost Analytics API's beta reports by project and project tag (a key-value label on a claude.ai project) suit four jobs:

- Finding out which projects cost the most.
- Loading each project's usage and cost into your own systems, such as your warehouse.
- Charging project work back to a cost center, a client-matter number or another code.
- Getting the numbers for only one project or one code.

Chargeback is one item on that list, so you don't need a billing purpose to use the reports.